**Setup for "Knowledge graph construction with Claude"**

The Claude Cookbook guide "Knowledge graph construction with Claude" begins by installing six Python packages with pip: `anthropic`, `requests`, `networkx`, `matplotlib`, `python-dotenv` and `pydantic`. It then calls `load_dotenv()` and creates a client for the Anthropic Python SDK with no arguments.

```python
%pip install anthropic requests networkx matplotlib python-dotenv pydantic
```

```python
import anthropic
from dotenv import load_dotenv

load_dotenv()
client = anthropic.Anthropic()
```